**How to scope a Claude feature request by its prerequisite**

A request such as "show this to the user" or "pull that report" usually depends on one specific header, key, or request mode. Three additions from December 2026 illustrate the steps.

**Step 1: match the need to the feature.**
- Telling users what Claude is working on while it thinks calls for thinking titles, short status lines that launched in beta on December 21, 2026.
- Letting Claude see a screenshot that an MCP tool returns calls for images from MCP tools, which launched in beta for the MCP connector on December 18, 2026.
- Learning which members took or completed Claude Academy courses calls for the Admin API endpoint added on December 21, 2026.

**Step 2: confirm eligibility.** Thinking titles work on Claude 4 and later models. The Claude Academy endpoint serves Claude Enterprise organizations, except those with HIPAA readiness enabled.

**Step 3: supply the prerequisite.**

| Feature | Requirement |
|---|---|
| Thinking titles | A streaming request, `thinking.display` set to `"titles"`, and the `thinking-display-titles-2026-12-01` beta header |
| MCP tool images | The `mcp-client-2026-11-21` beta header |
| Claude Academy enrollments | An Enterprise Admin API key with the `read:academy` scope |

**Step 4: adjust the code that reads the response.** Titles replace the thinking summary, so a component that expects a summary must change. MCP images are passed to Claude and also appear in the response's `mcp_tool_result` block, so code that reads that block should be ready for images.